Anthropic's approval for customer-owned storage under Enterprise Frontier Safeguards (beta) may span an entire organization or only selected workspaces. Attaching a bucket through the Admin API to a workspace outside that approval leaves everything as it was, and the message says the workspace isn't approved to use External Storage. The earlier register and activate steps can be refused with the same code, although there it is the organization's approval at issue, as no workspace is part of them. The response is a 400 error with `error.details.error_code` set to `grant_required`.